Every turn of a car-owner chatbot sends the same vehicle handbook PDF along with the driver's question, so the developer watches identical bytes leave the server again and again. Claude Platform's Files API removes that repetition. The handbook is uploaded once, and each later Messages API request points to it by its `file_id` inside a content block.

```typescript
const uploaded = await client.files.upload({
  file: await toFile(fs.createReadStream("handbook.pdf"), undefined, {
    type: "application/pdf",
  }),
});

const handbookBlock = {
  type: "document",
  source: { type: "file", file_id: uploaded.id },
};
```

That block can go into any number of `client.messages.create` calls. The content is still billed as input tokens when it is used in a message. This TypeScript form needs SDK 0.119.0 or later, and the Files API is not available on Amazon Bedrock or Google Vertex AI.